`mantle` is an upstream provider for the Claude apps gateway, meaning one of the destinations to which the gateway can send requests. It targets Amazon Bedrock's Mantle endpoint. The provider was added to the gateway in the Claude Code 2.1.283 release, dated September 25, 2026.